**Q: I'm on Claude Pro and I turned on the option to let my chats help improve Claude. Is anything actually protecting that data?**

Yes. On the consumer plans (Claude Free, Pro and Max, including Claude Code used with those accounts), Anthropic applies several layers of privacy protection to chats and coding sessions you allow it to use. Your data is de-linked from your user ID before any review, only a small number of model training personnel have access, tools filter or obfuscate sensitive data, and the data is used solely to make Claude better. You can change the setting at any time. Anthropic still recommends care with highly sensitive details such as passwords or card numbers, and conversations flagged by its safety classifiers may still be used for trust and safety work.